**Turning off background agents in Claude Code**

A user or team that doesn't want Claude Code background agents can switch them off completely, together with agent view, the research-preview screen that `claude agents` opens. An administrator who wants this enforced does so through managed settings. Two controls exist, and either one works: the environment variable `CLAUDE_CODE_DISABLE_AGENT_VIEW`, or the setting `disableAgentView` with the value `true`.